**Q: Two of our engineers hammer Claude all day and the rest of us use it now and then. Do we have to put the whole company on the expensive tier to keep those two happy?**

No. The Claude Team plan has two seat types, Standard and Premium, and an organization can mix them. Assign Premium seats to the two heavy users and leave everyone else on Standard. A Premium seat carries every feature that a Standard seat has and adds significantly more usage, which is why it suits power users who need extended capacity for demanding workloads. The occasional users on Standard seats keep all the Standard features; what they give up is the larger usage allowance.